# Telling three `400` responses apart in Claude Tag Bundle updates

Updates to a Bundle (the Claude Tag object that holds instructions, repositories, plugins, credentials, and domain entries) can fail with the same status for unrelated reasons. This comparison covers the beta Claude Tag API for Claude Enterprise organizations.

## `repository_limit_exceeded`

This comes from a repository update that adds an entry. If your lists look short, consider the limits that include access a read doesn't show: 32 GitHub organizations and personal accounts per Bundle and, within each one, 5,000 individually named repositories with write access and 5,000 read-only repositories.

## A `400` for an extra field

Update Bundle Plugins accepts `plugin_ids` and nothing else. This body is refused because of `instructions`:

```json
{"plugin_ids": ["<plugin ID>"], "instructions": "Be brief."}
```

Review the list before resending it. A list of IDs replaces the Bundle's plugins, ignoring repeats, and every plugin left out is removed and can't always be added back. An empty list or `null` clears them all, while omitting the field changes nothing.

## `plugin_not_available`

At least one added plugin, meaning one that the Bundle didn't hold, failed a condition. Plugins already held aren't checked, and a refused request stores nothing. Causes include these:

* The plugin belongs to a member. Only plugins that your organization owns or Anthropic publishes qualify.
* Content scanning withholds it.
* It comes from an Anthropic-published marketplace that your organization has hidden, or it needs the marketplace added or the plugin approved in claude.ai first.
* Skills are turned off in claude.ai. Plugins that Anthropic publishes for Claude Tag are exempt from this condition.

Group and administrator installation settings can trigger the code as well. Separately, an organization with restricted changes might be unable to add any plugin.